The founder of a tutoring service has sketched an app in which students sign in, hand in homework files and see changes as they happen. He worries about everything behind the screens, since he has no engineer to set it up, and he would also like an AI chat feature.

According to its Claude Marketplace listing, Lovable covers this with a production-ready backend, the backend being the part of an app that works behind the interface. The listing names four things that are set up automatically: scalable databases, secure login, file uploads and live updates. These match the founder's needs for stored records, sign-in, homework submissions and real-time changes. The listing also says AI features can be added in minutes, and gives chat, image generation and text analysis as examples. His chat feature falls among those, with the timing being the listing's own claim.